Attributing a Claude API request to the right workspace takes one shared identifier. Usage and Cost Analytics API rows have a `workspace_id` field, and Developer API keys in the Admin API have a `scope` field naming the workspace they are scoped to. Each uses the workspace's `wrkspc_` ID, the default workspace included. The matching value for an individual request, which shows where its usage, cost and rate limit consumption were counted, comes from the `anthropic-workspace-id` header on its response.